An outside accountant opens monthly workbooks from two clients, a landscaper and a florist. One workbook has four tabs and the other has three, and he wonders whether something went missing.

Both clients use month-end-prep, a skill in Anthropic's Small Business plugin, and the difference is expected. Its workbook, `close-packet-[YYYY-MM].xlsx`, has three standard sheets:

- `P&L` holds the ledger's profit and loss data, formatted.
- `Reconciliation` shows matched and flagged transactions side by side.
- `Action Items` lists outstanding flags, such as uncategorized items and missing receipts.

A fourth sheet, `Payroll`, appears only when a payroll connector (Gusto or QuickBooks Payroll) is connected. It places the totals from the Step 5a payroll cross-check, which covers what was actually paid in the month, beside the ledger's payroll expense and shows the delta between them.